An agent that logs in to an outside service needs credentials such as an API key, a personal access token, or OAuth access and refresh tokens, and these have to be protected. In the agent fleet run by Anthropic Japan sales rep Shahboz Ibragimov, no agent ever sees those secrets, a deployment draws only on the vaults required for its job, and a single step lets him cut access off. The feature that does this is the managed vault in Claude Managed Agents.